The listener-creator skill in Anthropic's Email Agent Demo tells Claude to begin by understanding the user's intent before writing a listener, the TypeScript file that reacts to email events. Claude parses the request for four things: the event type that triggers the listener; the filter conditions, such as sender, subject keywords or time; the actions, which can be notify, archive, star, mark as read or add label; and the priority, which is high, normal or low.